An independent developer has an agent filling in property listings on a real estate site. Each click adds another picture of the screen to the conversation, and the requests keep swelling. She wants the least complicated way to cap their size.

Anthropic calls the answer a rolling buffer in "Best practices for computer and browser use with Claude," published May 13, 2026, and describes it as the simplest way to keep a computer use agent's token count bounded. The agent keeps only the N most recent screenshots and drops the rest. Before each API call, her code walks the message array and replaces older image blocks with a short placeholder, for example a text block saying "[Image omitted]". Anthropic also advises doing the pruning in batches so that prompt caching keeps working.